**Filling in a museum's old catalogue screens**

Volunteers at a regional museum key each donated object into a decades-old desktop catalogue, one field after another. A developer wants Claude to operate those screens, and a single record takes many small steps.

Computer Use on Claude Platform fits, and its toolset is identified by this exact string:

```
computer_toolset_20260801
```

Four parts of the toolset shape the integration. It is made up of member tools, the individual tools grouped under that identifier. It takes configs as part of its setup. It offers batch actions, which are worth examining for a job with many steps per record. And it uses `toolset_name` on results, so the code that handles results needs to account for that field.

Computer Use also has stated API support terms, which the developer should confirm for the museum's setup before building.